CSRF protection, a defense against cross-site request forgery, must cover the form that lets a logged-in user add Sign in with Claude (beta), using a token tied to the session. The form uses `POST` rather than a plain link, displays the account's verified email address so the user sees which account is involved, and can't be framed by other sites. These measures exist because a browser can be tricked into logging in to the wrong account, for instance by an emailed sign-in link. Linking Claude there would direct the user's later sign-ins to it.